`CLAUDE_CODE_SKIP_PROMPT_HISTORY` is an environment variable that controls whether Claude Code saves a session's record to disk. Set to `1`, it makes Claude Code skip writing both prompt history and session transcripts. It works in three kinds of session: interactive sessions, non-interactive runs started with `-p`, and Agent SDK sessions. Ephemeral scripted sessions are a good fit for it.

```bash
export CLAUDE_CODE_SKIP_PROMPT_HISTORY=1
claude
```